Before letting his recruiting team rely on an assistant for offer letters, Tomás, an HR operations lead, wants to know what actions it can actually take in their signing account. A vague promise isn't enough; he wants the list.

The SignNow MCP server for Claude exposes 16 tools, which are the named operations Claude can call against a SignNow account. Several match the offer-letter routine closely. `list_all_templates` and `list_documents` cover seeing what is already in the account. `create_from_template` makes a new document from a template, and `update_document_fields` changes a document's fields. For getting a signature, `send_invite` sends an invite, and `send_invite_from_template` does so starting from a template. The remaining ten tools cover embedded workflows and retrieval. Tomás's recruiters can reach these actions by describing what they need to Claude in plain language.